Truncated axes, inconsistent intervals and 3D effects can distort how a chart is perceived, and someone reading quickly might be misled. For an analysis that includes charts, Claude looks for these problems and also confirms three basics: bar charts begin at zero and other axes at suitable values, scales match across charts meant for comparison, and each title describes its content accurately. The visualization step of validate-data, a skill in Anthropic's Data Analyst plugin, sets out these checks.